A sales dashboard's backend always appends a nudge such as "What should I do next?" after returning database rows to Claude. That worked until the developer let Claude query the database from scripts, using programmatic tool calling on the Claude API, where code in a code execution container (`code_execution_20260120` or later) calls the developer's tools.

While such calls are pending, the user message that answers them may hold `tool_result` blocks and nothing else. A `text` block makes the message invalid, even when it comes after the results. The valid shape is:

```json
{
  "role": "user",
  "content": [
    {
      "type": "tool_result",
      "tool_use_id": "toolu_01",
      "content": "[{\"customer_id\": \"C1\", \"revenue\": 45000}]"
    }
  ]
}
```

The rule covers only calls made from code execution. Replies to regular client-side tool calls may still carry text after the results, so the backend can keep its nudge there. The `caller` field on the `tool_use` block confirms whether a call is programmatic.